Colin, a systems administrator at a university lab, wrote a report on the saved logins for his Claude Tag sessions. His code treats a missing path list and an empty one alike, and it labels both "all paths". He also plans to let the script clean up old entries.

Both parts need care. In the beta Claude API, a Claude Tag Bundle credential, a secret that a Bundle holds for an outside service, has a boolean `read_only` field. When it is true, the API cannot update or delete the credential, and a person changes it in claude.ai.

The returned `path_prefixes` field, which lists the starts of the paths that the credential is sent to, depends on this flag. It is null when `read_only` is true, and an empty list when every path is allowed. Colin's report should separate the two cases, and his cleanup should skip read-only credentials.